The `aia-generation` skill in Anthropic's claude-for-legal repository, which guides Claude through an AI impact assessment, does not accept the mere presence of human review as evidence of oversight. Its intake asks how often the reviewer actually changes the AI's output, and it states its view of one answer directly: "If the answer is 'rarely' — the human isn't really reviewing; they're rubber-stamping."